The Ramp Data MCP, which lets Claude users access Ramp Data's corporate spend data, provides nine tools. Six belong to Ramp Rate, the part of Ramp Data on vendor adoption, pricing, and switching trends, and their names begin with `ramp_rate_`. The other three belong to the AI Index, the part on how businesses are spending on AI, and their names begin with `ai_index_`.

```
ramp_rate_list_categories
ramp_rate_get_category_summary
ramp_rate_get_category_vendors
ramp_rate_resolve_vendor
ramp_rate_get_vendor_profile
ramp_rate_compare_vendors
ai_index_get_adoption
ai_index_get_adoption_by_sector
ai_index_get_adoption_by_size
```